Mei manages a bookkeeping team. A colleague tells her that a lightly reviewed add-on in Claude is harmless to try, because surely such add-ons run in a restricted mode with less reach than the checkmarked ones.

Claude's labels don't work like that. A Community connector is one built by a third-party developer that Anthropic screened but didn't review in depth. Once it is connected, its tools have the same capabilities and access as any connector the user grants. The label does affect how the connector appears in the Connectors Directory and some features, such as whether an MCP App's embedded websites and entry points are available, but it places no limit on the tools themselves. Mei should review the requested permission scopes during authentication just as carefully as for any connector, and connect only to developers she trusts.